**Same US-routed Claude call from a Python worker and a TypeScript API**

*Side by side, please. I keep mixing up the two constructors.*

Both Anthropic SDKs name the Amazon Bedrock client `AnthropicBedrock`, but the package and the region option differ. Python imports it from `anthropic`:

```python
from anthropic import AnthropicBedrock

client = AnthropicBedrock(aws_region="us-west-2")
message = client.messages.create(
    model="us.anthropic.claude-opus-4-6-v1",
    max_tokens=256,
    messages=[{"role": "user", "content": "Hello, world"}],
)
```

TypeScript imports it from `@anthropic-ai/bedrock-sdk`:

```typescript
import AnthropicBedrock from "@anthropic-ai/bedrock-sdk";

const client = new AnthropicBedrock({ awsRegion: "us-west-2" });
const message = await client.messages.create({
  model: "us.anthropic.claude-opus-4-6-v1",
  max_tokens: 256,
  messages: [{ role: "user", content: "Hello, world" }]
});
```

Claude Opus 4.6 doesn't support API version `2026-10-21` on `bedrock-runtime`, so install `"anthropic[bedrock]<2"` with pip and `@anthropic-ai/bedrock-sdk@0` with npm, and pin them.